**We're tidying up workspaces and re-approving customers with a new scope. Will their live Claude tokens survive?**

Both chores can end them. For a `billing:attribution` connection in Claude Platform OAuth (beta), archiving the workspace that the tokens run in revokes them. Re-approval does too: once the customer approves a new authorization request with different scopes for the same user profile and you exchange its code, the new connection replaces the earlier one and the old tokens are revoked.

Other triggers include an unlink by either you or the customer, revoking any one of the connection's tokens at `https://auth.claude.com/v1/oauth/revoke`, and resending a replaced refresh token more than 30 seconds later. In every case the current access token goes as well, even with time left on it.